**What does a working Python call for summarizing a legal document with Claude look like?**

The Claude Cookbook guide "Summarization with Claude" (August 2024) reuses one Messages API call across its basic, multi-shot and guided legal summaries:

```python
response = client.messages.create(
    model="claude-sonnet-5-5",
    max_tokens=max_tokens,
    system="You are a legal analyst known for highly accurate and detailed summaries of legal documents.",
    messages=[{"role": "user", "content": prompt}],
    stop_sequences=["</summary>"],
)
```

Here `max_tokens` is a function argument that defaults to 8192. The `system` text casts Claude as a legal analyst, while `prompt` carries the instructions and document as a single user message. Because the prompt asks for the summary inside `<summary></summary>` tags, the stop sequence `</summary>` halts generation once the summary is finished.